The operations lead for a restaurant inventory app has drafted an email asking Anthropic for a document to sign, so that the company can extend Anthropic's safeguards program to restaurant groups. The app uses Claude Models on Google Cloud (Anthropic managed).

Acceptance of the Enterprise Frontier Safeguards (EFS) terms happens online, in the Verification Portal, and an admin has to do it. The admin goes to the Grants or Programs page of the Claude Console at https://platform.claude.com/settings/grants and clicks **Open Verification Portal**. From there, the admin follows the instructions for accepting the terms on the platform in use. The entry point is the same for Claude Platform on AWS. If the operations lead isn't an admin, the task passes to someone who is. The email is better saved for the next stage, when the Anthropic account team supplies the remaining setup steps.